**Q: Weird one. I approved two blocked actions in Claude Code, one with Enter and one with `r`. After closing the dialog, the Enter one is still listed and Claude never touched it. Bug?**

That's expected behavior when the two keys are mixed. On the **Recently blocked** tab of `/permissions` in the terminal, which lists actions stopped by auto mode's classifier, `r` approves an action for a retry and `Enter` approves it for later. If you press `Enter` on one row and `r` on another, the `Enter` row remains on the tab and Claude isn't told about that action.

You have two ways around it. Approve the leftover row on your next visit to the tab, or press `r` on both rows.